**`remaining` is unnecessary for uncompacted conversations**

`remaining` has no job in an agentic loop that sends the complete conversation every time. For such a loop, a Claude API task budget (advisory token allowance, beta header `task-budgets-2026-03-13`) needs only `type` and `total`, and the server tracks the countdown. Decrementing `remaining` while also resending full history under-reports the budget, which makes the countdown fall too fast and causes supported models such as `claude-opus-5-6` to finish earlier than the budget allows.

```python
output_config = {
    "effort": "high",
    "task_budget": {"type": "tokens", "total": 64000},
}
```

The dictionary above is Python.